In a university lab, Ravi has a spare machine registered as a self-hosted GitHub Actions runner, and he would like every job for the lab's public MCP server repository to run on it, including the release. The job that publishes to the MCP Registry (in preview) is one he should keep off that machine.

Self-hosted runners should be avoided for the publish job on public repositories, because pull requests from forks may be able to schedule jobs onto them. The publish job handles a high-value credential: for an organization namespace, the registry token can publish and overwrite any server under `io.github.<org>/*`. The warning holds even if the token is stored as an Environment secret with branch rules or a required reviewer. The example publishing workflows all use this setting:

```yaml
runs-on: ubuntu-latest
```